Dana's plumbing business is opening a second service area. She needs search advertising aimed at the new towns, shown during the hours her phones are staffed, and kept away from people searching for plumbing jobs.

Each of those needs maps to a Google Ads change in the listing for the Windsor.ai plugin for Claude. The plugin can create Search and Display campaigns, ad groups and responsive search ads, and pause or enable them. It can set budgets, bidding strategies, and target CPA (cost per acquisition) or ROAS (return on ad spend). It also handles geo and language targeting, ad schedules, keywords, negative keywords and Customer Match lists.

Dana would use geo targeting for the towns, an ad schedule for the hours, and negative keywords for the job seekers. The listing says Claude asks her to confirm each change and that the new campaign is created paused.